The bash tool (`bash`), text editor tool (`text_editor`) and memory tool (`memory`) are client-side tools used with the Claude API's `/v1/messages` endpoint. Each is eligible for zero data retention (ZDR), both Legacy ZDR and the beta Enterprise Frontier Safeguards ZDR (EFS ZDR), and each is eligible for HIPAA readiness. Bash and text editor run in the developer's own environment. The memory tool relies on client-side storage, where the developer controls data retention.